With a prompt written and a list of tools chosen, the developer of a driving school's lesson scheduler asks which call comes first. The plan is to put everything into the request that starts the conversation.

In Claude Managed Agents the first call is always `POST /v1/agents`. An agent is the persisted configuration, and `model`, `system`, `tools`, `mcp_servers` and `skills` are its top-level fields. A session, the actual run, requires the ID of an agent that already exists. There are no exceptions to this order.

```
POST /v1/agents      model, system, tools, mcp_servers, skills
POST /v1/sessions    agent: "agent_abc123"
```

So the scheduler's prompt goes in `system` on the agent, and its tools go in `tools`. Passing `model`, `system` or `tools` to `sessions.create()` as top-level fields is the mistake to avoid. Create the agent once, store its ID, and start a session for each booking conversation.